# Worked example: tracing a Claude Code session on Google Cloud

An admin wants to list what Claude Code in the terminal sends in one developer's session. The organization's Enterprise Admin Console connection uses in-app Workforce Identity sign-in, the developer runs Claude Code 2.1.345 or later, **Workforce Identity billing project** is empty, and **OTLP endpoint** is filled in.

1. **Sign-in to the organization.** After the developer approves in the browser, Claude Code holds a token that reads their profile and the Claude Desktop configuration that applies to them, **Connection** settings included. This token can't run a model.
2. **Identity provider.** Claude Code sends the authorization code and refresh token of the Workforce Identity sign-in to the organization's identity provider, which returns an ID token.
3. **Google token exchange.** The ID token goes to Google at `sts.googleapis.com` with the **Workforce Identity audience**. The billing project would normally go too, but that field is empty, so the **GCP project ID** is sent instead. Google answers with a Google Cloud access token.
4. **A web fetch.** Claude uses WebFetch on a page. The WebFetch domain check sends that page's host name to `api.anthropic.com`, unless the admin turned on **Skip WebFetch domain check**.
5. **An error.** No error report is sent, because the session runs under the console's settings.
6. **OpenTelemetry.** The data goes directly from the developer's computer to the organization's collector, without passing through Anthropic.

**Variation.** If the connection used in-app Google sign-in, the Google host for the sign-in would be `oauth2.googleapis.com`. Claude Code would send it that sign-in's authorization code and tokens, plus the organization's **Google OAuth client secret**.